**Q: I'm new to this. When people say "multi-agent system," do they mean something specific, or just a chatbot that does many things?**

It means something specific. Anthropic's article "Building multi-agent systems: When and how to use them," published January 23, 2026 and covering Claude Platform and Claude Code, defines a multi-agent system as an architecture where multiple LLM instances run with separate conversation contexts, coordinated through code. Each agent handles a distinct slice of a task. In the article's example, a subagent researches while an orchestrator plans. Anthropic credits this division with three effects: it protects context, it enables parallel work, and it allows specialization that a single agent can't sustain. The defining features are the separate contexts and the code that coordinates them.